`iq_deal:write` and `iq_deal:write:admin` are Zoom classic OAuth scopes described as "View and manage deal activities". Both cover the Zoom IQ read APIs List deals, Get deal information and Get deal activities, and both add Delete activity from the deal. That deletion is the only write API listed for them in the Zoom plugin's `classic-scopes.md` reference (anthropics/knowledge-work-plugins). All four APIs also appear there in versions marked [Deprecated].